**Giving a self-hosted agent reference memory that it cannot alter**

A team may want its agent to consult a shared style guide kept in a memory store without changing it. In a self-hosted Claude Managed Agents (beta) sandbox, the stored copy can be protected at several points: the worker uploads nothing from that directory, the memory-store endpoints reject writes using the session's `secret`, and the `write` and `edit` tools return tool errors, the sole memory errors an agent sees. The local copy is less guarded, since `bash` can still modify it; those modifications never sync and vanish at the next remote change. Attaching the store with `access: "read_only"` produces this behavior.